**My key has the right scope, yet the Claude IP allowlist API still returns 403. What else could it be?**

Check `error.details.error_code`. The Claude Admin API's IP allowlist endpoints (beta, header `admin-ip-allowlist-2026-10-22`) have three coded 403 errors with causes other than scope:

- `ip_not_in_allowed_range`: the allowlist is on and your address isn't listed. Send from a listed address, or try again later if you just added its range.
- `sandbox_egress_restricted`: the request came from a Claude sandbox with restricted network access. Send it from outside the sandbox.
- `ip_allowlist_changes_disabled`: Anthropic sets this organization's list. Reads work, but you can't replace it, so contact Anthropic support at https://support.claude.com.